Switching an application from one Claude model to another leaves its ability to read PDF files intact, because every model has it. The same holds when work moves between the Messages API and Managed Agents, where the capability is always on. What can differ is the hosting platform: several accept only base64-encoded PDFs, and some offer the capability only through the Messages API. The capability is called PDF support.